Math, coding and SQL generation, delivered with enough accuracy to build user trust, were the requirements one global beauty company set for its AI. Rigorous auto-evaluation testing led it to Claude, with results that showed superiority across multiple use cases and especially on complex analytical tasks. That is how Anthropic's enterprise AI transformation guide for retail describes the choice made by L'Oréal.